The **pinned retention boundary** governs paging through `GET /v1/compliance/apps/sessions/local/{local_session_id}/messages` in the Claude Compliance API. The retention boundary is the point at or before which turns are never returned. It is fixed when the first page of a walk (one pass through the session's pages) is read, and it is honored for 24 hours. A cursor, meaning the `next_page` token passed as `page`, that is older than that is rejected with an explicit 400. Restarting the walk reads the session under the current boundary.